**`CLAUDE_CODE_USE_POWERSHELL_TOOL` alongside a Bash deny rule**

`CLAUDE_CODE_USE_POWERSHELL_TOOL`, set to `1`, keeps Claude Code's PowerShell tool on even when a deny rule removes the Bash tool. It matters on Windows with Git Bash installed, where denying Bash otherwise turns PowerShell off too. Set the variable in your environment or in the `env` block of a settings file:

```text
CLAUDE_CODE_USE_POWERSHELL_TOOL=1
```